Kenji is prototyping a price-watching assistant for a restaurant owner and wonders whether he needs a whole delivery queue on day one, and what the possible endings of each wake-up are.

Anthropic's guide "Building always-on agents" says a run, one period of the agent's work, can end in one of three ways. The agent sends a message to the outbox, where finished work waits to be delivered. The agent decides that nothing needs to be sent. Or the agent uses a deferred tool call, a paused action, to request permission or additional input.

On the queue question, most always-on agents can get by with a "send" tool that delivers the message directly to the user. A formal outbox is only needed to pace the agent's messages or to let the agent recover from errors. Unless Kenji needs one of those, the send tool is enough.